A property management company has Claude produce monthly owner statements from a written procedure. The right procedure gets picked every time, yet two problems appear in trial runs. Sometimes the step that validates the totals is skipped, and some finished statements have broken tables or a missing line of rent data.

The procedure is packaged as an Agent Skill, a directory holding `SKILL.md` and bundled files. Two separate evaluation dimensions cover these symptoms.

Instruction following measures whether Claude follows the Skill's instructions accurately. Skipped validation steps and use of the wrong libraries are example failures.

Output quality measures whether the Skill produces correct, useful results. Generated reports with formatting errors or missing data are the example failure.

The developer should treat each as its own approval gate before deployment, checking both how the work was done and what the statement contains.